**`${VAR}` expansion in `.mcp.json` (Claude Agent SDK)**

A reference like `${API_KEY}` in a `.mcp.json` file expands the named environment variable at runtime. `.mcp.json` is the config file, loaded via `settingSources`, in which the Claude Agent SDK can find MCP (Model Context Protocol) servers listed under `"mcpServers"`. Here the reference fills a server's `env` field:

```json
{
  "mcpServers": {
    "api-server": {
      "command": "npx",
      "args": ["-y", "<MCP_SERVER_PACKAGE>"],
      "env": {
        "API_KEY": "${API_KEY}"
      }
    }
  }
}
```

Expansion also works in `headers`, as in `"Authorization": "Bearer ${API_TOKEN}"`.